An observatory's telescope scheduling service accepts no fixed API keys. Clients sign a short-lived token and trade it for access. The staff engineer has an RSA key protected by a passphrase and was about to write a small signing proxy for Claude.

Claude Tag can do the signing. The Claude Tag API, in beta and available only to Claude Enterprise organizations, offers the `oauth2_jwt_bearer` credential type. Claude Tag signs a JSON Web Token (JWT) with RS256, exchanges it for an access token as RFC 7523 describes, and puts that access token in the `Authorization` header of Claude's request.

The signing key belongs in `auth.private_key`, which is required. It must be an unencrypted RSA private key in PEM format, so the engineer needs a copy without the passphrase. The field is secret, so responses leave it out.